**Telling Claude to stay on topic versus keeping it there**

A builder on Claude Platform might write a system prompt asking Claude to discuss only a customer's own bookings and assume the output is now limited. For classification purposes, that request alone changes nothing. Claiming that instructions or output are restricted, and so that the offering is non-promptable rather than promptable, requires the product itself to enforce the restriction. The mechanisms that do this enforcing are called guardrails. Builders who offer their customers Enterprise Frontier Safeguards (EFS), or zero data retention (ZDR) on certain models, need them for any offering they classify as non-promptable.